**I pass `'red'` as a color to `Text` in my Claude Code mod. Do `Raster` cells use the same names? Also, how do I leave a cell's background alone?**

`Raster` cells use numbers, not names. A `Raster` is the terminal-only element that draws a grid of colored cells, and each cell's color and background color is a 24-bit RGB value written in hexadecimal. For instance, `0xc62828` is a red, `0x2e7d32` a green, and `0xf9a825` an amber.

For the terminal's default color, use `0x01000000`. That value sits one above the 24-bit range, and it means "use the terminal's default." Giving it a name keeps the code readable:

```javascript
const DEFAULT_COLOR = 0x01000000
```

Put `DEFAULT_COLOR` in a cell's background position, the third of its three numbers, to keep the terminal's own background.